**`host` in a GitHub entry**

`host` is a string in a GitHub entry of `managedMcpServers`, the managed-configuration key for MCP servers in Claude Desktop on 3P (third-party). It stays blank for github.com. For GitHub Enterprise Server, it holds the base URL of the organization's instance. A `host` value that includes a port works only when the entry also sets `clientId`, the GitHub OAuth app client ID.

```json
{ "name": "github", "server": "github", "host": "https://github.example.com" }
```